**Tracing Claude Managed Agents spend to its origin**

The cost of Claude Managed Agents sessions can be traced along three lines: the agent a session belongs to, the deployment that started it, and the environment where it ran. Getting separate rows for each value means grouping by `agent_id`, `deployment_id` or `environment_id` in `group_by[]`. Narrowing a report to chosen values uses the corresponding filters, which are `agent_ids[]`, `deployment_ids[]` and `environment_ids[]` on `GET /v1/organizations/analytics/cost`, the Claude API's beta cost analytics endpoint named Get Cost By Dimension.